A behavior change in the `ant` CLI needs a test that fails before it and passes after, and reviewers mark its absence as Important. They use the same label when logic exists in several copies and only one copy gets the fix. Hand-written lists are covered as well: if a list of fields, variants or names is also carried by generated code, and missing a member would cause a bug, it needs a tripwire test. The document that sets these expectations is REVIEW.md in anthropics/anthropic-cli.